Calling `.text` on every entry of a Claude API response assumes that the reply contains nothing but text, and the Anthropic Ruby SDK makes no such promise. The response array is polymorphic: an entry may be a ThinkingBlock, a ToolUseBlock or another class instead of a TextBlock, and those entries raise `NoMethodError` when asked for `.text`. A type check in front of the call avoids the exception when walking `message.content`.

```ruby
# Raises NoMethodError on any entry that is not a TextBlock
message.content.each { |block| puts block.text }

# Reads text from TextBlock entries only
message.content.each { |block| puts block.text if block.type == :text }
```